A mid-conversation `role: "system"` message delivers an operator instruction inside the `messages` array of a Claude API request, on models that support it, such as Claude Opus 4.8. It cannot be `messages[0]`; the initial prompt belongs in the top-level `system` parameter. Its content is also limited, since the message is text-only.